**Five wrong assumptions about linked customers in Claude Platform OAuth**

Linked billing in Claude Platform OAuth (beta) represents each customer as a user profile in the app owner's organization, tied to the customer's Claude organization by a connection. The Claude Console and `GET /v1/user_profiles/{id}` report on both, and these five readings of them are mistaken.

**"Once the status is `connected`, the request will bill the customer."** The value of `connection_status.type` makes no such promise. Each request that bills a customer needs handling for the `403` codes and for the two `402` billing errors.

**"The User profiles page can enforce a usage limit."** Its figures refresh about hourly, and a request may need a few hours to show up. They aren't for halting a customer at an amount of your choosing. The customer's own spend caps do that.

**"Your spend is the customer's bill."** The column is your own cost for the profile's requests, measured before Anthropic applies credits. Customer-paid requests raise **Requests** and **Tokens** only. The customer's payments and rates are not displayed on the page.

**"Every teammate can see who is linked."** Only members with the Admin role see **Linked** (active connection), **Unlinked** (connection ended), **Not linked** (never linked) and **Unlink**.

**"`oauth_connections.data` is always the complete list."** For any status, it lists the profile's connections to your app, with a maximum of 100. `truncated` is set when the list might be incomplete, so check it before treating the list as whole.